The owner of a language school would like help with her advertising from inside Claude, but one worry holds her back. She does not want a budget raised or a new campaign created without her seeing it first.

The Ads by Markifact plugin addresses that point in its Claude marketplace listing, which states: "Every change waits for your approval." According to the listing, Markifact builds campaigns and ads and manages budgets, bids, keywords and audiences. It also runs PPC (pay-per-click) and paid social reports and audits across the ad platforms it supports, including Google Ads, Meta Ads, TikTok Ads, LinkedIn Ads and Microsoft Ads. For the school owner, this means that a changed bid, an edited keyword list or a new audience would, as the listing describes it, wait until she approves it.